To save users some typing, Owen wants to give a long type in the Anthropic SDK for Python a shorter second name, and to make a general error importable from the browser tools module. Would either pass review?

The repository's own rules in `REVIEW.md` of anthropics/anthropic-sdk-python list both as Important findings. A `TypeAlias`, plain assignment or empty `BaseModel` subclass that only renames an existing type is reported, unless it keeps an old public name importable. Owen's short name is new, so that exception doesn't help him.

On errors, reviewers report one exported from `src/anthropic/tools/browser.py` or `src/anthropic/tools/computer.py` when it is not specific to that toolset. Shared errors have their own export location, `src/anthropic/tools/__init__.py`. Owen drops the alias and leaves the general error to be exported from there.